**Tooling and NRE pricing (supplier-quote-request skill)**

In the Claude for Manufacturing plugin, the supplier-quote-request skill's bid-comparability reference requires that tooling and NRE (non-recurring engineering) be priced separately and never folded into the piece price. Its reason is visibility: a supplier who buries tooling in the unit price appears expensive at a low quantity and cheap at a high one, and the buyer has no way to see the cause.